`anthropics/claude-quickstarts` is the GitHub repository whose `computer-use-demo` directory holds Anthropic's reference implementation of Claude's computer use tool. It is a complete working example of Claude controlling a desktop with screenshots, mouse and keyboard. For security and isolation, it runs the whole computing environment inside a Docker container. Port mappings on that container allow a person to view the environment and interact with it.